# Decision Guide: What Goes Under "Do these three things"

A report from the growth-pulse skill in Anthropic's Small Business plugin ends with recommendations under the heading "Do these three things". The skill's output template shows three situations that Claude may face when filling that list.

**The numbers reveal something to fix.** Write the item in three parts: the action, the reason with the number cited, and what the action is worth.

```
1. **<Action>** — <why, citing the number> · <what it's worth>
2. **<Action>** — <why> · <what it's worth>
3. **<Action>** — <why> · <what it's worth>
```

**Something is performing well but has not been proven at higher volume.** Recommend waiting. The template treats a deliberate "don't do anything yet" as a real recommendation that can occupy one of the slots. Its made-up worked example includes this action:

```
3. **Hold paid-social spend where it is.** It is performing, but do not scale yet —
   one more month of data will show whether USD 18 per lead holds at higher volume.
```

The advice keeps spend steady for another month so that the owner learns whether cost per lead holds at higher volume before scaling.

**Nothing moved much.** Report a steady period as steady. The template's instruction is "Do not manufacture drama," and its calm-month sample lists a single item that begins "Nothing urgent this week." That sample still notes one thing worth watching, referral share, and suggests a deliberate test next month.

The template explains why the list should not be padded with urgency: "A pulse that invents three urgent actions every week trains the owner to stop reading it."